"let SFTP reach your home folder" is one of the phrases that can appear in the second sentence of Claude Desktop's notice that previews, attachments, the Changes pane, and copied plugins are off in an SSH remote session. The fix is on the host: set up the SSH server so that SFTP sees the home directory at the same path as the login shell does. The user then quits and reopens Claude Desktop and starts a new session.